**Q: How is Claude meant to handle shaky or contradictory findings when it answers through the enterprise-search plugin? I don't want a rumor from an old chat stated like settled fact.**

The knowledge-synthesis skill, part of that plugin in Anthropic's knowledge-work-plugins repository, lists both problems as anti-patterns. One is presenting uncertain information with the same confidence as well-supported facts. The other is presenting conflicting information without flagging the conflict. In their place, the skill tells Claude to flag confidence levels when appropriate, surface conflicts explicitly, and attribute all claims to sources. For old or informal material, its low-confidence example includes the wording "The information may be outdated" and suggests checking with the team for current status.